Seeing an improvement persuades in a way that a number alone does not. After eval-driven tuning of a Claude-powered app, pick two or three cases where the targeted behavior shows up, and lay out the same prompt twice, side by side: once as the baseline handled it, once as the winning version did. These are the before/after transcript pairs that belong in the final report of `/claude-api hillclimb`.